`model_extra` gives you, as a dict, all the extra fields on a response from the Anthropic Python SDK. Responses are Pydantic models, and extra fields are the response properties that aren't documented. A single one can also be read by attribute, as in `response.unknown_prop`, where `unknown_prop` stands for the property's actual name.

```python
from anthropic import Anthropic

client = Anthropic()

response = client.messages.create(
    model="claude-opus-5-6",
    max_tokens=1024,
    messages=[{"role": "user", "content": "Hello"}],
)

print(response.model_extra)
```